**Which HTTP statuses on Claude API OpenTelemetry deliveries mean my endpoint is struggling, and which mean it rejected the payload?**

When the Claude API sends spans to a destination (your OTLP endpoint), status 408, 429, or any 5xx likely means that the endpoint was overloaded, was limiting the rate of requests, or hit an error. The API retries those deliveries later, a limited number of times.

Among the remaining 4xx codes, 401 and 403 suggest a wrong authentication header, and 404 suggests a wrong URL path. Any 4xx other than 401, 403, 404, 408, or 429 likely means that the endpoint refused the request, for example over its size or format.